**Preventing Claude from opening sessions on screen**

Claude in a local Code tab session of Claude Desktop can open other sessions on screen, such as in the side-by-side split view, and a permissions setting turns that off. Where it goes depends on the organization. When `allowManagedPermissionRulesOnly` is set, an administrator has to put it in managed settings. Otherwise either `~/.claude/settings.json` or managed settings will do. The entry denies `mcp__ccd_window__open_session_in`:

```json
{
  "permissions": {
    "deny": ["mcp__ccd_window__open_session_in"]
  }
}
```